**Running `claude -p` with a path in the sandbox `ask` list. It gets blocked and never prompts. Why?**

That is expected. In Claude Code v2.1.354 or later, `sandbox.filesystem.ask` names paths you approve before sandboxed commands use them, usually through a permission prompt after Claude finishes responding. Some situations block the path with no prompt at all, and `claude -p` runs are one of them.

The origin of the entry can have the same result. `ask` entries that arrive from the Enterprise Admin Console, or from parent settings, also block access without showing a permission prompt. Those are examples rather than the complete set of no-prompt cases.